A trade journalist writing about defenders who adopt AI wants to know what problem pushed one provider to do it. Anthropic's case study on eSentire, a managed detection and response company, states the challenge as matching attacker speed without sacrificing depth. AI-powered attacks run at thousands of requests per second, a pace no human security operations center (SOC) team can match. eSentire had to investigate live threats across thousands of heterogeneous customer environments and reason about attacker intent with incomplete information. It wanted a senior analyst's depth on every signal, not just the ones flagged as critical. "When attackers can run AI agents that move faster than any human SOC, the only viable response is AI that defends at the same speed and depth," said Dustin Hillard, CPTO of eSentire. "That's what we built on Claude."